**I assumed `resized_size()` was only for shrinking uploads. Why does the Claude Cookbook's Python zoom tool call it when enlarging things too?**

`resized_size()`, the reference function from Anthropic's vision coordinates guide, computes the size Claude resizes an image to. The zoom tool, which magnifies an image region at Claude's request, uses it twice.

Before uploading, it resizes the image shown to Claude, so the zoom coordinates Claude sends map 1:1 onto the image you hold. When zooming, it scales the cropped region up to the largest size within the model's image budget, so every element gets as many 28×28-pixel patches as possible. The second use feeds in deliberately oversized dimensions and lets the function come back down to the largest size that fits:

```python
def zoom_size(width: int, height: int) -> tuple[int, int]:
    return resized_size(width * 10_000, height * 10_000)
```